Someone maintaining an older Claude API application may ask for "mythos 5" or "fable 5" and mean exactly that release. Those requests can still be met: "fable 5" is `claude-fable-5` and "mythos 5" is `claude-mythos-5`, and both older versions remain served. If the person is starting something new, the recommendation in either case is `claude-fable-5-2`, the ID of Claude Fable 5.2.